# Choosing between ppt-template-creator, pptx and skill-creator

Anthropic's anthropics/financial-services GitHub repository includes a skill called `ppt-template-creator` in its financial-analysis vertical plugin. Its instructions name two other skills, `pptx` and `skill-creator`, and the right choice among the three depends on what the user is asking for.

**The user wants a presentation.** Use the `pptx` skill. The ppt-template-creator skill says plainly that it "creates SKILLS, not presentations" and redirects requests for actual decks.

**The user wants to turn their PowerPoint template into a reusable skill that can generate presentations later.** Use `ppt-template-creator`. Its description restricts it to this case only. The user supplies a .pptx or .potx file, and the result is a folder with this layout:

```
[company]-ppt-template/
├── SKILL.md
└── assets/
    └── template.pptx
```

The `SKILL.md` in that folder must be self-contained. Every instruction is embedded in it, so it needs no reference back to ppt-template-creator, the meta skill that produced it.

**The question is about general skill-building best practices.** Refer to `skill-creator`. The ppt-template-creator skill limits itself to PowerPoint-specific patterns.

The second and third cases overlap in practice, because ppt-template-creator hands two of its seven workflow steps to `skill-creator`:

| Step | Action | Uses `skill-creator`? |
|---|---|---|
| 1 | User provides the template (.pptx or .potx) | No |
| 2 | Analyze layouts, placeholders and dimensions | No |
| 3 | Initialize the skill structure | Yes |
| 4 | Copy the .pptx to `assets/template.pptx` | No |
| 5 | Write SKILL.md | No |
| 6 | Generate a sample presentation to validate | No |
| 7 | Package into a .skill file | Yes |